**How can I tell whether Claude Code is really using my rotated client certificate? I don't see anything in the output.**

Start the session with debug logging:

```bash
claude --debug
```

The log is written to `~/.claude/debug/<session-id>.txt`, not the terminal. Search it for this line, which confirms that Claude Code picked up the new mutual TLS (mTLS) certificate and key:

```text
Stale connection — reloaded rotated mTLS client material
```

If the line is missing, the rotation may still have worked. Claude Code can also pick up replaced files while applying settings, and it doesn't write this log line in that case.